AWS-managed infrastructure with zero operator access, combined with a request format matching the first-party Claude API, described a research preview that began on April 7, 2026. It put the Messages API on Amazon Bedrock. The launch region was `us-east-1`, and getting in at that stage meant asking an Anthropic account executive for access. This endpoint is Claude in Amazon Bedrock (`bedrock-mantle`), served at `/anthropic/v1/messages`.